`GetAICconversationarchives` is the operation ID of the only endpoint listed for the Zoom AI Companion API in the rest-api reference of the Zoom plugin, part of Anthropic's knowledge-work-plugins repository. The operation's summary is "Get AI Companion conversation archives," and it belongs to the Archive tag. Its method and path are:

```
GET /aic/users/{userId}/conversation_archive
```